The pane of Replay Theater, a Claude Code mod that replays the last turn's file edits, displays one edit at a time. Each step lists the file, the tool, a count of added and removed lines, and a short diff in red and green. A strip of numbered cells represents every step, with the current one highlighted, while the header reads like "step 2 of 5". Prev, Next and Close buttons move through the steps.